A strategy analyst at a mid-sized company keeps getting uneven results when she asks Claude to dig through the shared Google Drive: sometimes old drafts, sometimes no file names. She wants one repeatable search routine.

Anthropic's March 5, 2026 guide "Skills explained" shows such a routine inside its example competitive-analysis research agent. A Skill is a folder of instructions, scripts and resources that Claude loads when relevant. The sample Drive navigation Skill, written for an example company called Meridian Tech, includes these steps:

```
1. Identify topic category (product, market, customer)
2. Search relevant folder with targeted keywords
3. Retrieve 3-5 most recent/relevant documents
4. Cross-reference with `/Strategy & Planning/` for context
5. Cite sources with file names and dates
```

The routine belongs in a Skill because it is procedural knowledge: the MCP connection gives access to the Drive, and the Skill says how to search it. The folder path is Meridian Tech's, so the analyst would substitute her own.